An operations analyst at a logistics company on the Claude Team plan sees three lines for a single Tuesday: Chat, Cowork, and Chat and Cowork unified. He expected one scheme or the other and suspects the report counted something twice.

Seeing all three on one day is possible and expected. Chat and Cowork unified is the line for the new unified Claude experience, where a chat continues into a cloud session when a task needs to run code or work with files. Counting follows each member, and the deciding test is whether that member had access to the unified experience at the moment the usage happened. If they did, the usage goes under Chat and Cowork unified; if they didn't, it's reported under Chat or Cowork. A Team organization's reports can therefore show the three lines side by side on the same date.